Seven jobs map to seven skills in one Claude marketplace plugin. A register of signed contracts comes from `pandadoc-contract-register`, and product or developer answers from `pandadoc-documentation`. Per-recipient signing progress is handled by `pandadoc-engagement-tracker`, follow-up messages by `pandadoc-followup-list`, and HTML document design by `pandadoc-html-design`. Upcoming renewals and expiries go to `pandadoc-renewal-radar`, while pipeline reporting belongs to `pandadoc-signing-velocity`. All seven are listed as included in the PandaDoc plugin for Claude.